**Where to look when a spatial transcriptomics run goes wrong**

Five problems in spatial transcriptomics analysis with scvi-tools have a documented cause and fix: training that is slow, cell type proportions that come out as NaN, every spot receiving the same cell type, deconvolution (the estimate of cell type proportions per spot) that is poor, and too few genes shared between the single-cell reference and the spatial data. All five appear in one troubleshooting table, found in the spatial deconvolution reference of the scvi-tools skill. That skill ships in Anthropic's bio-research plugin, hosted on GitHub at anthropics/knowledge-work-plugins.